A solo game developer, Mateo, wants Claude to clone an open-source project and install its dependencies in a Cowork task. He has started typing registry hostnames into his allowed list one at a time, and he'd rather not open the whole internet.

A middle option covers this. On an individual plan, he sets **Which sites to allow** to **Standard download sites only**, found in **Settings > Capabilities** by clicking **Manage** next to **Allowed websites** (which the Free plan doesn't show). On Team and Enterprise plans, the admin's equivalent is setting **Domain allowlist** to **Package managers only**.

Shell commands can then reach:

- `anthropic.com` and `claude.com` hosts
- domains under **Add a website** or **Additional allowed domains**
- common package registries
- `github.com`

At this level `github.com`, `registry.npmjs.org`, `registry.yarnpkg.com` and `crates.io` are download-only, so Mateo pushes and publishes from a terminal on his own computer.